**`sandbox.network.deniedDomains`**

`sandbox.network.deniedDomains` is a Claude Code setting, added in version 2.1.113, that blocks specific domains for the sandbox's network access. Its entries take effect even when a broader wildcard in `allowedDomains` would otherwise permit the same domains, so a denied domain stays blocked.

```
sandbox.network.deniedDomains
```